`resource` is the request parameter that names the audience when an Azure workload asks its platform's local endpoint for a Microsoft Entra token to exchange with the Claude API. Its value is `api://<APP_ID>`, where `<APP_ID>` is the client ID of the app registration that represents the Claude API audience in your tenant. VMs and VM Scale Sets send it to the Azure Instance Metadata Service (IMDS). App Service, Functions and Container Apps send it to the URL in `IDENTITY_ENDPOINT`. In Python, the IMDS request parameters look like this:

```python
AUDIENCE = "api://<APP_ID>"
params = {"api-version": "2018-02-01", "resource": AUDIENCE}
```